**Which Claude model IDs let me turn thinking off?**

Ten models on the Claude API support turning off thinking, meaning that Claude answers without reasoning up front:

- `claude-opus-5`
- `claude-sonnet-5-5`
- `claude-sonnet-5`
- `claude-haiku-5-5`
- `claude-haiku-4-5-20251001`
- `claude-opus-4-8`
- `claude-opus-4-7`
- `claude-opus-4-6`
- `claude-sonnet-4-6`
- `claude-opus-4-5-20251101`

The setting is not identical across the list. Claude Sonnet 5.5 (`claude-sonnet-5-5`) takes `thinking: {"type": "between_tools"}`, while Claude Haiku 5.5 and Claude Opus 5 take `thinking: {"type": "disabled"}`, and these three require `high` effort or lower. Claude Sonnet 5.6 is absent from the list because thinking is always on for that model.